Machine time is expensive at a small fabrication shop, so its scheduling agent pushes each cutting job to the queue as soon as that job's instruction finishes streaming. The developer reasons that a fully received instruction must be good.

With streamed strict tool calls on the Claude API (`strict: true`, model `claude-opus-5-6`), that reasoning fails. A `tool_use` block is closed once it gets `content_block_stop`, but closing does not make it safe. The calls in a response should run only when two conditions both hold: the stream ends with `message_stop`, and the stop reason is `tool_use`. After any other stop, such as `max_tokens` or `schema_enforcement_failed`, or after an `error` event, the last call might be incomplete, and even closed blocks are unsafe to run.

The agent should hold every job in memory until the stream is over, check both conditions, and then either queue the jobs or drop them all.